**Q: I've got `dev_overrides` in my `~/.terraformrc` pointing at my local build of the Anthropic Terraform provider. I still run `terraform init` first like always, yes?**

No. When you run a local build of the Anthropic Terraform provider through `dev_overrides`, the setting that points Terraform straight at your repository checkout, you skip `terraform init` and run `plan` or `apply` directly. One case needs an extra step. If your configuration uses modules, run `terraform get` first:

```sh
$ terraform get
$ terraform plan
```

A configuration without modules can begin at `plan` or `apply`, once the binary has been built with `scripts/build-provider`.